Every edit script at a podcast-hosting company first downloads Claude's whole network rule, then sends all of it back, for fear that a missing field will be erased.

That round trip isn't needed for the fields that stay the same. In the Claude Tag API (beta, Claude Enterprise organizations only), a domain entry allows or blocks requests to named hosts, and updating one is partial: omitted fields keep their stored values. This Python SDK call sends only `match.methods`, so the hosts remain as they were:

```python
client = anthropic.Anthropic()

domain = client.beta.organization.claude_tag.bundles.domains.update(
    "apr_01Tk7mWb4XcQ9dF2yLs8Vn3e",
    bundle_id="capp_011CZkZjLP1cWxj5EtMmdgbq",
    match={"methods": ["GET", "HEAD", "OPTIONS", "POST"]},
)
```

The entry's `apr_` ID is the same afterward, so stored references still point to it. A list that you do send replaces the stored list, which is why the call names all four methods. The Enterprise Admin API key needs the `write:claude_tag` scope.